**How to tell that Claude Code summarized a conversation while you were away**

A user returning to the Claude Code terminal after a long break can check whether the conversation was summarized in the meantime by looking for a notice on screen. Claude Code's idle compaction, the feature that condenses a long unattended conversation just before its prompt cache runs out, leaves a visible line when it runs. The opening words to look for are "Compacted while idle", and the complete text is "Compacted while idle, before the prompt cache expired".